**Q: The follow-up suggestions after a differentiated lesson are just a generic menu, aren't they? Same list every time?**

They aren't meant to be. On the first output turn, Anthropic's k12-lesson-differentiation skill has Claude offer 3–4 iteration options in chat, one short line each, specific to the lesson at hand. One option is required: the FA follow-up prompt from the subject reference file, which is the skill's file for math, ELA, science or social studies. The skill gives these examples of possible options: a tiered ELD layer with WIDA-banded sentence supports, IEP-goal-specific scaffolds for a named goal area, a fourth intervention tier below the prerequisite, and tightening scope to the exit ticket only.